`skill/SKILL.md` is the front door of the single-agent-loop skill in Anthropic's single agent loop kit. It is short and points at one step file at a time, all in `skill/steps/`:

- `00-audit.md`: inventory every subagent and give each a verdict
- `01-baseline.md`: reuse evals, fill gaps or build one, and score today's system
- `02-merge.md`: merge two subagents that always run together
- `03-fold.md`: fold a subagent into a skill and tools
- `04-as-tool.md`: keep a subagent, but call it as a tool with a structured result
- `05-upkeep.md`: shrink the prompt, prune skills, settle ownership